**Claude Code tells me "Your organization requires Trusted Devices for Remote Control, but this device is not enrolled". How do I enroll this computer?**

Sign in from Claude Code on that machine:

```text
/login
```

Enrollment happens as part of sign-in, so running `/login` is the fix. The message appears when two things are true: your organization has Trusted Devices enabled, and the machine you are using has not enrolled yet. It concerns Remote Control, the Claude Code feature that connects claude.ai/code or the Claude app for iOS and Android to a session running locally on your machine.